**Can I use a skill's name as its ID when my MCP host tracks skills?**

No. In the Model Context Protocol (MCP) Skills Extension (SEP-2640, a Final-status proposal created 2026-04-23), which serves Agent Skills as MCP resources, `name` is only a label. A skill is a directory of workflow instructions with at least a `SKILL.md` file, and what identifies it inside one server is its `uri`, such as `skill://git-workflow/SKILL.md`. Once your host connects to several servers, the `uri` alone is not enough either. The identity is then a pair: the server that the skill came from plus the `uri`. Show `name` to people and models as a label, and look skills up by that pair. SEP-2640 records the design as accepted, and the current MCP specification holds the authoritative requirements.